Leaving the legacy Claude Sonnet 5.5 for a current model neither gains nor loses token capacity: the context window stays at 1M tokens and the synchronous output limit stays at 128K. What can shift is the base price per million input and output tokens. From a starting point of $2 / $10, it doubles to $4 / $20 on Claude Opus 5.6 and quadruples to $8 / $40 on Claude Fable 5.2. It begins at $0.10 / $0.50 on Claude Haiku 5.5 and is unchanged on Claude Sonnet 5.6.